Checking a draft handout that patients will sign before joining a drug study, a regulatory affairs associate wants a list of topics it must cover. Anthropic's clinical-trial-protocol skill in the anthropics/healthcare repository gives the key elements of informed consent under 21 CFR 50.25, the US regulation it cites for this content.

The twelve elements are the research purpose, duration, procedures, experimental nature, risks and discomforts, benefits, alternatives, confidentiality, compensation (if applicable), voluntary participation, withdrawal rights, and contact information. Compensation is the one element that the skill marks as conditional. The associate can go through the informed consent form one element at a time and flag any that is absent. The skill's README states that generated protocols do not substitute for legal review.